**Three numbers for sizing an Inference hooks server: 30, 40, and 64 MiB**

30 MiB is the default file size limit for uploads under Inference hooks file checks (beta, Claude Enterprise). About 40 MiB is what the request for such a file can reach once it includes the content, since that adds roughly a third. 64 MiB is the cap that no request of any kind to the AI security server goes beyond. All of these requests travel uncompressed. Anthropic calls them frames, and the one sent for an upload is the file frame, which stays small if it has no content.